**Why a profile's base URL is not applied in the Anthropic Rust SDK**

When a Rust program ignores a profile along with that profile's base URL, a custom authentication header is one possible reason. The Anthropic Rust SDK drops its whole credential search (named profile, workload identity, active profile) once an `authorization`, `api-key` or `x-api-key` header is present, and the profile's base URL goes with it. Such a header can come from two places worth checking: a call to `default_header` on the builder, or the environment variable `ANTHROPIC_CUSTOM_HEADERS`.